**Can Claude tidy up or correct the day records before it stores them?**

The morning-plant-pulse skill in Anthropic's Claude for Manufacturing plugin tells Claude to store the records in `day_records.json` as they are. That file comes from the compute engine `pulse_compute.py` and holds one record per production day the exports cover. The skill permits a single addition: where Claude traced commitment impact, it adds that impact to the day's `exceptions`. In `pulse_model.json`, a null `commitment_impact` on an exception is left for Claude to trace through `sales_order`. Beyond adding traced commitment impact, the instruction is to change nothing else in the records.